Amara designs a seat-picker for a travel booking service. A person clicks a seat, the widget must tell the host application, and the host must be able to send updates back. She has an idea for improving that back-and-forth and wants to know who sets the rules for it in the Model Context Protocol (MCP) world.

The answer is the MCP Apps Working Group, the body behind MCP Apps, the official extension for interactive user interfaces over MCP. One of its in-scope areas is the app interaction model: the protocol by which user, app and host interact. Bi-directional messaging and app tools are examples of what that covers. Amara's proposal about two-way communication therefore belongs with this group, where technical design within scope is settled by WG consensus.